The new Claude experience combines chat and Claude Cowork into one. It is rolling out to Pro, Max, and Ultra plans. Team and Enterprise plans follow a different rule: on those plans the new experience is available where the **Chat and Cowork unified** setting is turned on.